**The Maintain stage in the AI-native SDLC**

Maintain, in Claude Academy's AI-native SDLC playbook, is the stage where agents monitor live deployments. Any breached control band is diagnosed and written back into the loop as a new `intent.md`, the human-readable, machine-actionable file used to capture pain points in the Plan stage. In the traditional software development lifecycle (SDLC), humans watch production for bugs.